**When I fill in the build plan for Anthropic's long-horizon coding agent demo, how am I supposed to tell the agent what "finished" means?**

Use the `<success_criteria>` section of prompts/BUILD_PLAN_TEMPLATE.md in anthropics/riv2025-long-horizon-coding-agent-demo. It asks you to define what "done" looks like along five dimensions. Functionality lists which features must work. User experience covers responsiveness, transitions and feedback. Technical quality means TypeScript strict mode, no console errors and passing tests. Visual design is adherence to the aesthetic guidelines defined earlier in the plan. Build means a clean build with no warnings. Keep in mind that the repository was built for the AWS re:Invent 2025 demo and is now archived and no longer maintained.